**`CLAUDE_CODE_DISABLE_REPLAYED_THINKING_PROBE` in Claude Code**

`CLAUDE_CODE_DISABLE_REPLAYED_THINKING_PROBE`, set to `1`, turns off a pair of retries in Claude Code v2.1.334 or later. Those retries can follow a `400` or `422` response that Claude Code doesn't recognize, on any connection other than a direct one to the Claude API. Retry one resends the request unchanged. Retry two leaves out the thinking blocks from earlier turns. The variable disables both of them together.

```bash
export CLAUDE_CODE_DISABLE_REPLAYED_THINKING_PROBE=1
claude
```